A newer timestamp on a Claude Tag Slack workspace record is a signal to re-read the workspace, and it is no proof that a setting was edited. Setting changes always advance the time, yet so can changes to things that appear in no response. A Bundle being attached or detached leaves it alone unless something else changes too. In the Anthropic Terraform provider, this last-changed time is `updated_at` on `anthropic_beta_claude_tag_slack_workspace`.

```hcl
output "last_change" {
  value = data.anthropic_beta_claude_tag_slack_workspace.main.updated_at
}
```